`PERMISSION_DENIED` is the Zoom Apps SDK error code for a missing capability or scope. Capabilities are listed in the app's `config()` call and scopes are set in the Zoom Marketplace, and the Zoom plugin's troubleshooting guide says to add the missing item in both places. The guide covers two related symptoms. An API call that fails silently points to a missing OAuth scope, which is added in Marketplace > Scopes tab. A failing `runRenderingContext` call needs `'runRenderingContext'` added to the `config()` capabilities.